**Q: One of our analysts has months of Claude for Office conversations on her laptop. Am I right that clearing the manifest with the plugin's script leaves her history alone?**

Yes. Neither `clear-addin-cache` script in the claude-for-msft-365-install plugin can touch user data. Chat history, skills, MCP registrations and memory are stored by the WebView and keyed by the origin the add-in is served from, not by add-in ID. On macOS that data sits in `Data/Library/WebKit/WebsiteData`, a different subtree from the manifests in `Data/Documents/wef`. On Windows the clear script only ever writes to `HKCU` in the registry, never to disk. The plugin's `debug` command says clearing the manifest by ID is safe on a machine whose history matters.